**So when a POST hits my two-way Claude Code channel, how does it get to Claude, and where does the chat ID come from? Do I have to send one?**

In the example `webhook.ts` (TypeScript, Bun), the server makes the ID itself from a counter declared as `let nextId = 1`. A channel is an MCP server, here called `mcp`, that pushes events into a Claude Code session. After the `GET /events` route, the handler does this:

```ts
if (req.method !== 'POST') return new Response('POST only', { status: 405 })

const body = await req.text()
const chat_id = String(nextId++)
await mcp.notification({
  method: 'notifications/claude/channel',
  params: {
    content: body,
    meta: { chat_id, path: url.pathname, method: req.method },
  },
})
return new Response('ok')
```

Other non-POST requests get a 405 and never reach Claude. The `ok` doesn't mean Claude processed the event, since Claude Code doesn't acknowledge notifications. Team and Enterprise organizations must explicitly enable channels, which are in research preview.